Site restrictions for web tools become part of the agent definition in Claude Managed Agents. A developer coming from the Messages API, where each call to the web search or web fetch server tool is filtered by lists sent in that request, no longer repeats those lists. They are written a single time when the agent is configured. No renaming is needed during the migration: the list of the only reachable hosts is still `allowed_domains`, and the list of unreachable hosts is still `blocked_domains`.

```json
{
  "type": "web_search",
  "name": "web_search",
  "enabled": true,
  "allowed_domains": ["docs.example.com", "arxiv.org"]
}
```